An operations engineer runs an agent that reads log files one after another. Hours in, the conversation is stuffed with output from lookups that no longer matter.

The `clear_tool_uses_20250919` strategy, part of context editing in the Claude API, removes old tool results once a threshold is exceeded. It is configured with `trigger` (the input-token threshold), `keep` (how many recent tool uses to retain) and `clear_at_least`. The entry goes in the `edits` list of `context_management`:

```python
{
    "type": "clear_tool_uses_20250919",
    "trigger": {"type": "input_tokens", "value": 5000},
    "keep": {"type": "tool_uses", "value": 2},
    "clear_at_least": {"type": "input_tokens", "value": 2000}
}
```

These values come from the Python Claude Cookbook tutorial for Claude Sonnet 4.6 (May 22, 2025), where 5,000 was a low demo threshold and 30-40k tokens was advised for production. It described the feature as beta, called through `client.beta.messages.create` with `betas=["context-management-2025-06-27"]`.